Two worries reach the administrator of a telehealth scheduling product in the same week. Operations fears that developers' coding sessions will eat into the capacity that the patient-facing assistant needs, and accounting wants no single engineer to run up an open-ended bill.

Claude Platform has a separate Claude Code control for each worry. Claude Code usage is rate-limited separately from other API workloads, and an admin can cap its share of the organization's limits under Rate limits in the Claude Console, at `platform.claude.com/spending/rate-limits`. That answers operations.

For accounting, the tool is a per-user monthly spend limit. These limits are supported in the Claude Code workspace, the one Anthropic creates automatically when a member first signs in to Claude Code with a Claude Console account. No other workspace supports them, so the workspace behind the scheduling assistant cannot get per-person monthly limits in the same way.